**What problem does offering ZDR to end customers solve, and can we sign up?**

It's for running eligible customers' requests with zero data retention (ZDR) on Claude models that require data retention. If your product sends end-customer traffic to those models, this is how eligible customers get ZDR on it.

Availability is limited, because only some companies can offer it. Check Anthropic's Verification Portal for terms. If none appear, put three questions to your account team: whether you can offer ZDR, which terms apply, and how to accept them. A company without an account team asks the Anthropic sales team at https://claude.com/contact-sales.